**SEP-2260 prohibits standalone server requests**

SEP-2260 (2026-02-16, Final) says that Model Context Protocol (MCP) servers MUST NOT implement standalone `roots/list`, `sampling/createMessage` or `elicitation/create` requests. Standalone means sent on an independent communication stream, unrelated to any client request. The pattern is unsupported, and future transport implementations are not required to support it. This Python background task shows the prohibited behavior:

```python
# ❌ PROHIBITED: Standalone server push
async def background_task():
    while True:
        await asyncio.sleep(60)
        # Try to initiate sampling without any client request context
        await session.create_message(...)  # NOT ALLOWED
```